**Q: First week with Claude Managed Agents in Python. How can I see which agents in my session are busy, and is the main agent in that output too?**

List the session's threads, since each agent works in its own:

```python
for thread in client.beta.sessions.threads.list(session.id):
    agent = thread.agent
    label = agent.type if agent.type == "advisor" else agent.name
    print(f"[{label}] {thread.status}")
```

Each line shows a label in brackets followed by the thread's status. Advisor threads are labeled by the agent's type, and all others by the agent's name.

Yes, the full list contains the primary thread. You can pick it out by its `parent_thread_id`, which is `None` in Python (`null` in the API). Every remaining entry is a child thread. The call lives under `client.beta` and uses the Managed Agents beta, header `managed-agents-2026-04-01`.